An admin searching for a machine-wide registration of the closed Claude Science desktop app on Windows won't find one, because it appears under the signed-in user's **Settings > Apps > Installed apps**. Its launch logs and state are written to `%LOCALAPPDATA%\ClaudeScience`, and a sandbox state folder sits under `%LOCALAPPDATA%`. The program itself is installed for each user in `%LOCALAPPDATA%\Programs\ClaudeScience`.